Browsing the Anthropic programs open to their organization, and applying for them, is what an end customer can do right after linking a Claude Platform user profile through your enrollment link, since they stay in the Verification Portal. The screen in front of them at that point has a **View programs** button and a **View linked accounts** button, under the confirmation title **Profile linked**.